**Q: We rewrote our conduct policy after the events we're investigating. The employment-legal memo should cite the new version since that's what's in force today, right?**

No, it should cite what applied back then. The Relevant Policies part of the memo template in the internal-investigation skill, from Anthropic's employment-legal plugin, covers only policies that were in effect at the time of the alleged conduct and that bear on the issues under investigation. It requires the version to be cited. The template is explicit on your situation: "Do not cite policies that were adopted after the conduct." If the earlier version was in effect when the conduct allegedly occurred and bears on the issues, that is the one to cite.